**What is Ryan Law going to talk about from his own experience?**

In "Back to Individual Contributor (IC)", a guest lecture listed on claude.com for December 17, 2026, Grab's Ryan Law is to share two things. The first is how he decided that an individual contributor (IC) role, one without a team to manage, was right for this stage of his career after serving as Head of Engineering at Grab. The second is what he is still learning about leading as an IC while, in the listing's words, "AI agents fundamentally change how software gets built." His views are his own and don't represent Anthropic.